**We planned to buy Priority Tier for our Fable traffic. If Claude Fable 5.2 lacks it, we'll just stay on 5.1. Reasonable?**

Staying behind gains you nothing on that front, because neither Claude Fable 5.2 nor Claude Fable 5.1 has a Priority Tier.

Where the two differ is rate limits. Claude Fable 5.1 (`claude-fable-5-1`) shares one rate-limit pool with Claude Fable 5 (`claude-fable-5`), so traffic to either model draws on the same allowance. Claude Fable 5.2 (`claude-fable-5-2`) has its own rate limit, separate from that pool. Requests you move to `claude-fable-5-2` count against its limit and stop consuming the one that the two older Fable models share.